Before any clarifying question goes to a teacher who wants a science lesson, four items are to be read from the conversation itself. They are which state the teacher is in, whether OpenSciEd is the curriculum in use, which grade band applies, and what standard and phenomenon context has been given. This assess-first instruction to Claude appears in `references/science.md`, the science pedagogy file of the `k12-lesson-plan-creation` skill in anthropics/k12-teacher-skills.